The getting-started checklists in the Zoom plugin's `build-zoom-team-chat-app` skill ask for different credentials depending on the API. A Zoom Team Chat API integration, which sends messages as a real authenticated user, needs the Client ID and Client Secret. An app on the Zoom Chatbot API, which sends messages as a bot, needs five: Client ID, Client Secret, Bot JID, Secret Token and Account ID. The skill is part of Anthropic's `knowledge-work-plugins` repository.